**How many rows does the Claude cost endpoint return?**

*I called `GET /v1/organizations/analytics/cost` for a whole month and got back one row. Shouldn't there be one per day?*

One row is correct when you set neither `group_by[]` nor `time_bucket_width`. The `data` array of the Claude API's beta Get Cost By Dimension endpoint holds one row per combination of your `group_by[]` dimensions that has usage or cost in the range, and per time bucket as well when `time_bucket_width` is set. This request gives daily rows per model (`ending_at` is required with buckets):

```http
GET /v1/organizations/analytics/cost?starting_at=2026-09-01T00:00:00Z&ending_at=2026-10-01T00:00:00Z&time_bucket_width=1d&group_by[]=model
anthropic-beta: analytics-usage-cost-2026-08-24
```

Rows arrive in the order set by `order_by` and `order`. If you also split by `cost_type` or `token_type`, those component rows stay adjacent and are ranked together as one unit.